# Reference card: checkpoints for running the EFS setup file in AWS

Both setup files for customer-owned storage on Amazon S3 produce the bucket, its KMS key, and the IAM roles that Anthropic uses. Customer-owned storage belongs to Enterprise Frontier Safeguards (EFS), which is in beta, and keeps Sealed Safety Data in your own cloud account. The files and their commands, with your values filled in, come from the **Connect storage** dialog in the Claude Console.

| Checkpoint | CloudFormation | Terraform |
| --- | --- | --- |
| Where to save the file | An empty folder | An empty folder, because Terraform loads every `.tf` file that it finds there |
| Account check | `aws sts get-caller-identity` shows the bucket's AWS account | The same command and the same check |
| What to run | The dialog's deploy command, as shown | The dialog's commands, from that folder |
| What to leave unchanged | The stack name, `anthropic-storage-<RoleDigest>` | The file |
| Sign of success | `Successfully created/updated stack` and the stack's name | `Apply complete!` and a list of outputs |

**CloudFormation notes.** The template refuses every stack name except the supplied one. You don't need to look up `RoleDigest`: this 20-character value is part of the deploy command already.

**Terraform notes.** Use Terraform 1.5 or later with version 5 or 6 of the AWS provider. Each apply, the first and all later ones, shows a plan that you should read before you type `yes`. A first plan that lists something to destroy means that you stop. The outputs of a finished apply include the bucket's name, the bucket's region, and the ARN of the KMS key.